**Q: Old Docker engine, pre-23.0. Anything special needed to build the claude-cookbooks research-agent image?**

Yes, run the build with `DOCKER_BUILDKIT=1`. The research-agent build in `claude_agent_sdk/hosting/` relies on an ignore file named `Dockerfile.dockerignore`, which sits beside the `Dockerfile` and carries a prefixed name. Using that file requires BuildKit, which is the default builder in Docker 23.0+ and in Docker Desktop. On those setups the plain build command is enough, while an older engine needs the variable:

```bash
cd claude_agent_sdk/
DOCKER_BUILDKIT=1 docker build -f hosting/Dockerfile -t research-agent .
```

The command is run from `claude_agent_sdk/`, the parent of `hosting/`, because that directory is the build context.